**Review my plan: rewrite the agent's message, then return it as the tool result**

*For a Claude Fable 5 agent's user-messaging tool, I planned to polish the text before display and echo it back to the model.*

Skip both steps. Your UI should show the input directly, and the tool result should be just a simple acknowledgement. The pattern exists so that content reaches the user as Claude wrote it. The definition needs a single required string, `message`:

```json
{
  "name": "send_to_user",
  "description": "Display a message directly to the user. Use this for progress updates, partial results, or content the user must see exactly as written before the task finishes.",
  "input_schema": {
    "type": "object",
    "properties": {
      "message": {
        "type": "string",
        "description": "The content to display to the user."
      }
    },
    "required": ["message"]
  }
}
```

Claude Fable 5 rarely calls this tool unless the system prompt also instructs it to.